# Code Review: Collecting Built-in Tool Results from a Bedrock Session

The Python function under review gathers the results of built-in tool calls from a Managed Agents session on Amazon Bedrock. It calls the beta List Events endpoint through `get`, the team's own HTTP helper, which sends a GET request and returns the parsed JSON body.

```python
def tool_results(get, session_id):
    path = f"/anthropic/v1/sessions/{session_id}/events"
    params = {"types[]": ["agent.tool_result"], "limit": 5000}
    return get(path, params)["data"]
```

**The filter is too narrow.** `types[]` is used correctly in form, since its values match the `type` field of returned events. A built-in tool call's result, however, may be recorded as `user.tool_result` or as `agent.tool_result`. Both belong in the filter.

**The limit is out of range.** A page holds at most 1000 events, and 1000 is also the default. The parameter can be dropped.

**Only one page is read.** Later pages need the `page` parameter, filled with the opaque `next_page` cursor of the preceding response.

```python
def tool_results(get, session_id):
    path = f"/anthropic/v1/sessions/{session_id}/events"
    params = {"types[]": ["user.tool_result", "agent.tool_result"]}
    events = []
    while True:
        body = get(path, params)
        events.extend(body["data"])
        cursor = body.get("next_page")
        if not cursor:
            return events
        params["page"] = cursor
```

**A note for later changes.** Removing `types[]` entirely returns every event type. Anyone who extends the filter with `agent.mcp_elicitation` or `user.mcp_elicitation_response` must plan for a 400 error when the service lacks MCP elicitation support, and must then repeat the request without those two values.